**Q: I added `"global"` to the allowed geos on our migrated Claude workspace, but `usage.inference_geo` still says `"us"`. What did I miss?**

The default. A workspace migrated from the legacy US-only opt-out has `default_inference_geo: "us"`, so requests that omit `inference_geo` keep running in the US. Moving to global routing takes two changes: include `"global"` in `allowed_inference_geos`, and set `default_inference_geo` to `"global"`.

Use the Data residency page in the Claude Console, or put the fields in the `data_residency` object of an Admin API Update Workspace request:

```json
{
  "data_residency": {
    "allowed_inference_geos": ["us", "global"],
    "default_inference_geo": "global"
  }
}
```

Make this switch if your data residency requirements have changed and you want global routing's better performance and availability.